A cloud administrator at a retail company reaches Claude through Claude Platform on AWS. She wants to see her organization's user profiles, but the command a friend sent her targets `api.anthropic.com` with an API key, and her shell holds AWS credentials.

On Claude Platform on AWS, the List User Profiles endpoint, `GET /v1/user_profiles`, is called at a regional host, and the request is signed with AWS SigV4:

```bash
curl https://aws-external-anthropic.$AWS_REGION.api.aws/v1/user_profiles \
    -H 'anthropic-version: 2026-10-21' \
    --aws-sigv4 "aws:amz:$AWS_REGION:aws-external-anthropic" \
    --user "$AWS_ACCESS_KEY_ID:$AWS_SECRET_ACCESS_KEY" \
    -H "x-amz-security-token: $AWS_SESSION_TOKEN" \
    -H "anthropic-workspace-id: $ANTHROPIC_AWS_WORKSPACE_ID"
```

The region appears in both the hostname and the `--aws-sigv4` string. Her access key ID and secret key go in `--user`, the session token goes in the `x-amz-security-token` header, and the workspace ID goes in the `anthropic-workspace-id` header.